**I've been treating the `description` on my Claude API tools as a comment for teammates, one line on what the function does. Does the wording matter to the model at all?**

It matters directly. In the Claude API, the `description` field of a tool is what Claude uses to decide when to use that tool, so it works as an instruction to the model as well as a note for people.

Write it in detail, and be prescriptive about when to call the tool. Saying only what the tool does leaves out the circumstances that should prompt a call. For a tool that looks up fresh information, add a sentence such as "Call this when the user asks about current prices or recent events". Keep the explanation of what the tool does, and put the when beside it.